Amara is preparing a Claude Enterprise rollout at a publisher. Her list includes developers who will use Claude Code daily and marketers who will use chat for copywriting, and no single spending figure suits both.

User-level spend caps fit this case. They set consumption limits for individual accounts, and they are essential when usage varies significantly across roles. Before rollout, Amara should define consumption tiers based on role type, such as light, standard, and power. A tiered structure makes caps easier to assign and adjust consistently, so each new account falls into a known tier.

She should also start conservatively. Increasing a cap when a user asks is easier than walking back an overage conversation. An individual limit always overrides a group limit, regardless of which is higher, so any cap she sets on one account replaces the limit that person's group would have supplied.